**Q: I've been repurposing webinars in Claude Cowork, and the first draft is decent but not quite there. Any quick ways to improve it?**

Two techniques help. First, give Claude something to match: drop an example you like into the working folder, which is the folder on your machine that Claude reads from and writes drafts to. Claude matches that example's structure and voice.

Second, ask for options by adding this to your prompt:

```
draft three versions with different angles
```

From the three versions, pick the one that works best, or mix the best lines from each into your final piece.